In a physics lab, Tomasz works on a Linux workstation and reaches the group's storage through paths like `/net/labstore/results.html`. He wants Claude Code to publish a results page from that storage as an artifact, but Claude Code answers `Not published: that file is on a network share`.

The trouble is the automount path. A path of the form `/net/<host>/page.html` names a network host, and looking it up contacts that host, so Claude Code refuses to read or publish the file. On macOS or Linux, the fix is to mount the share at a directory, such as one under `/mnt` or `/Volumes`, and publish from there. Tomasz mounts the storage at `/mnt/labstore` and asks Claude to publish `/mnt/labstore/results.html` in place of the `/net` path. His labmate on a Mac does the same with a directory under `/Volumes`.